`claude_code.permission_mode_changed` is an OpenTelemetry event that Claude Code logs for some permission mode changes. Examples include cycling modes with `Shift+Tab`, an SDK `setPermissionMode()` call, approving a plan in the terminal, and leaving auto mode because it's no longer available. The event records the switch itself. For grouping tool calls by the permission mode each was checked in, use the `permission_mode` attribute on the Tool decision (`tool_decision`) event, which requires Claude Code v2.1.301 or later.